**Which settings belong in the same row of a comparison table?**

A developer building a results table for Claude Sonnet 4.6 and Claude Sonnet 5 has to decide which configurations count as equivalent. Pairing them because their effort levels carry the same name is the approach to avoid, since `high` on Sonnet 5 is roughly comparable to `max` on Sonnet 4.6. Configurations should be grouped by what the runs show, and the quantity to match is the observed length of the thinking.